**Treating MCP skill files as local paths**

A host application may want the model to open every supporting file of a skill with the ordinary file-read tool, even when a Model Context Protocol (MCP) server holds it. Each read under a designated path then becomes a `resources/read` call at the time of access, and prefetching the files to fill that path is prohibited (MUST NOT). Giving every server its own root keeps server identity in the path. SEP-2640, the MCP Skills Extension created 2026-04-23, describes this as a virtual mount of the `skill://` namespace, which removes the need for a `read_resource` tool.